One round of chat in Anthropic's Streamlit support example, written in Python, has three visible steps. The customer's text appears under the user role, an "Eva is thinking..." indicator runs, and Claude's complete answer fills a slot reserved in the assistant bubble. Submitting text through `st.chat_input` triggers the sequence, `st.spinner` draws the indicator, and `st.empty()` reserves the slot:

```python
if user_msg := st.chat_input("Type your message here..."):
    st.chat_message("user").markdown(user_msg)
    with st.chat_message("assistant"):
        with st.spinner("Eva is thinking..."):
            response_placeholder = st.empty()
            full_response = chatbot.process_user_input(user_msg)
            response_placeholder.markdown(full_response)
```

Here `chatbot` is an instance of the example's `ChatBot` class, which calls the Anthropic SDK.